A sales manager training a new hire wants to explain what happens between typing a prospect's name and seeing the result. The enrich-lead skill in the Apollo plugin for Claude Code and Cowork gives Claude five steps in a fixed order.

First, Claude parses the input and pulls out identifiers such as a name or email. Second, it enriches the person, looking up their contact details through Apollo after warning that this consumes 1 Apollo credit. Third, it enriches their company using the company domain. Fourth, it presents the contact card in a set format. Fifth, it offers next actions for the user to choose from.

The order matters because the company lookup uses the domain of the person found in step two, and the card draws on both lookups.